**Q: I wrote a custom lookup tool for the Claude Agent SDK that only fetches data. When Claude calls it several times in one turn, the calls queue up instead of running in parallel like `Grep` does. What am I missing?**

Custom tools default to sequential execution. To enable parallel execution for yours, set `readOnlyHint` in the tool's annotations.

The field name comes from the MCP SDK, and both the TypeScript and Python Agent SDKs use it as written. That means it is `readOnlyHint` in Python as well, even though Python options such as `max_turns` use snake_case.

The SDK runs state-modifying tools like `Edit` and `Write` in sequence to avoid conflicts, so the hint suits tools such as your lookup that only read.